**Troubleshooting entry: the Claude Approvals check never shows up**

Claude Approvals is a check on GitHub pull requests that reports who still has to approve. When it can't run, it can post nothing at all, so a missing check may come with no comment and no error to read. The author of the pull request can rule out these causes without an administrator's help.

*Is the pull request a draft?* Approvals posts no check on drafts. Mark the pull request ready for review.

*Is the policy file where Approvals looks?* The file belongs at `.claude/approvals.yml` in the root of the repository, on the default branch, and it must contain this line:

```yaml
version: 1
```

If the file isn't there, no check appears.

*Has anything happened since the policy file merged?* If nothing has happened on the pull request since the merge, push a commit to it.

*Which branch does the pull request target?* A policy runs either in observe mode or enforced. In observe mode, expect no check on a pull request that targets a branch other than the default branch. The exception is a pull request that changes a policy file or a classifier file.

*Does a rule cover the changed files?* Under an enforced policy, the check can also be absent when no rule covers any file that the pull request changes.